**Q: We're writing shared token-expiry logic for several Zoom integrations. I believe the access token lifetime is the same whichever flow issues it. Correct?**

Yes. The Zoom plugin's OAuth flows guide, part of Anthropic's knowledge-work-plugins repository, gives the access token a lifetime of 1 hour in all four Zoom OAuth flows: Server-to-Server (S2S) OAuth, User OAuth, Device Flow and Chatbot. The access token is the Bearer token that an app sends with its API requests.

The flows differ in what happens once that hour is over. The guide lists refresh tokens for User OAuth and Device Flow. It lists none for S2S OAuth or Chatbot, where the app requests a new token when the old one has expired.